**I assumed `eager_input_streaming: true` always means unchecked, immediate fragments. But on Claude Sonnet 5.6 my tool's input still showed up in one lump at the end. The tool also has `strict: true`. What gives?**

The combination explains it. In the Claude API, `eager_input_streaming: true` normally turns off the buffering and validation of a tool's input so that fragments stream as they're generated. On Claude Opus 5.6 and Claude Sonnet 5.6, however, a tool that also sets `strict: true` is still checked, and its input can arrive all at once at the end.

So on those two models, the eager flag doesn't assure incremental delivery for a tool with both settings. Write your stream handling so that it works when the whole input comes late in a single piece.